The prompt that a Team or Enterprise user types into Claude is not sent to Google when the answer includes a map or weather information. What travels in its place is a generic search request that Claude derives from the query, accompanied by the user's IP address and, with consent, the user's location data. This is how Claude handles content powered by Google Maps.